**Advisor config fields**

The advisor config fields in Anthropic's computer-use-best-practices quickstart govern the experimental advisor tool, through which the executor model consults a more capable model. They include:

```
advisor_model
advisor_max_uses
advisor_max_conversation_uses
advisor_caching
advisor_reminder_interval
```

`advisor_max_uses` is a per-request cap. `advisor_max_conversation_uses` limits use across the conversation: after it is reached, the loop drops the advisor and strips its result blocks from history, because the API rejects orphaned results.